**Writing values for a self-hosted Claude Managed Agents server. Is `1_000` fine for an integer, and can a delay just be `30`?**

Neither matches the formats that the server's settings use.

An integer is plain digits, with no sign, no leading zero, and no underscore, so write `1000`. That also rules out `+5` and `007`. A duration is a number with a unit, such as `30s`, `5m`, or `1h`.

```yaml
server:
  max_connections: 1000
  shutdown_delay: 30s
```

Lists are the type whose form depends on where you set them. In the settings file, write a YAML list. In an environment variable, write the same items as one comma-separated string.